**How to keep a Zoom user's access token valid and safely stored**

Zoom User OAuth 2.0 access tokens last 1 hour, so an app must renew them with a refresh token. The Zoom plugin's REST API authentication guide, in Anthropic's knowledge-work-plugins repository, handles this with an Express.js helper named `getValidToken(userId)`.

1. Load the user's saved tokens with `getStoredTokens(userId)`.
2. Test `tokens.expiresAt < Date.now() + 60000`. The condition is true when the token has expired or is within one minute of expiring. When it is false, return the stored access token.
3. When it is true, POST `grant_type=refresh_token&refresh_token=${tokens.refreshToken}` to `https://zoom.us/oauth/token` with Basic client credentials. Save the new access token and the refresh token from the response, and return the new access token.
4. Catch a refresh that fails with `invalid_grant`. That error means the refresh token has expired or been revoked, so the user has to authorize again:

```javascript
try {
  const newToken = await refreshToken(refreshToken);
} catch (error) {
  if (error.response?.data?.error === 'invalid_grant') {
    // Refresh token expired or revoked
    // User needs to re-authorize
    redirectToOAuth();
  }
}
```

5. Protect whatever gets saved. The guide recommends encrypting tokens at rest, and for web apps it recommends secure, httpOnly cookies:

```javascript
const encryptedToken = encrypt(accessToken, encryptionKey);
await db.tokens.save({ userId, encryptedToken });

res.cookie('zoom_token', accessToken, {
  httpOnly: true,
  secure: true,
  sameSite: 'strict',
  maxAge: 3600000
});
```

Two practices are marked as bad in the guide: placing a token in `localStorage` and writing a token to a log.